# Questions and answers for implementers of MCP SEP-2322

These answers describe MCP SEP-2322, Multi Round-Trip Requests (Final, created 2026-02-03), as accepted. The current MCP specification holds the authoritative requirements. A server asks for input with `inputRequests`, and a client answers with `inputResponses`. The ephemeral workflow keeps no server state, while the persistent workflow uses Tasks.

**Must my server store state just to ask an opening question?**
No. A tool that needs input first and persistent processing later can ask in the ephemeral workflow and create its task after the input arrives, so storage begins only when work can begin.

**When should my server return a `JSONRPCErrorResponse`?**
Use it for protocol errors: malformed JSON, an invalid schema, or an internal server error that prevents processing. Include an appropriate code and message. The server SHOULD check that the client's data is a valid `inputResponses` object that parses correctly.

**What if a `tasks/input_response` parses but lacks a required value?**
The server acknowledges it with a `JSONRPCResultResponse`, holds off on processing, and keeps the task in `input_required`. The client's next `tasks/result` call brings a new input request for the same information.

**Is my client stuck if the user will not answer?**
It is not. In the persistent workflow a client MAY leave a task's input requests unfulfilled, and cancelling the task is then available to it.

**Can repeated asking be abused?**
A malicious client can load a server by deliberately sending incorrect answers that trigger the same request over and over. Malformed requests already allowed similar load, and rate limiting and throttling are standard protections.